**When to type `yes` in terminal `ssh` after a Claude Desktop host key error**

Matching fingerprints are the one condition for answering `yes`. After Claude Desktop refuses an SSH host key, you may connect from a terminal on your computer to see how `ssh` treats that key. If the fingerprint on screen is different from the machine's own, stop without connecting. Being unable to verify it leads to the same decision. This rule covers the case in which `ssh` pauses and asks whether to continue connecting.